Every quote in the Claude for Manufacturing plugin would have blocked on labor and burden if there had been no way to store a rate, since the `quote-build` skill blocks the line fed by a missing rate. That was the earlier situation: `onboarding`, `quote-build` and `daily-production-report` all carried the secret-storage rule, yet no mechanism implemented it. The plugin closed the gap with `secret-config.md`, which defines what the rule means in a running plugin so that no skill has to invent it.